**How to set up the Claude API in Python and give Claude a tool**

These steps follow the Claude Cookbook customer service agent recipe of April 3, 2024. That recipe builds a chatbot with three client-side tools, meaning tools executed by your own code: `get_customer_info`, `get_order_details` and `cancel_order`. Together they let the bot look up customers, fetch order details and cancel orders for the customer.

**1. Install the library and create a client.**

```python
%pip install anthropic

import anthropic

client = anthropic.Client()
MODEL_NAME = "claude-opus-5-5"
```

**2. Describe each tool as a dictionary.** A tool has three keys: `name`, `description` and `input_schema`. The schema is of `"type": "object"`, lists each parameter under `properties` with its own type and description, and names the mandatory parameters in `required`.

```python
tools = [
    {
        "name": "get_order_details",
        "description": "Retrieves the details of a specific order based on the order ID. Returns the order ID, product name, quantity, price, and order status.",
        "input_schema": {
            "type": "object",
            "properties": {
                "order_id": {
                    "type": "string",
                    "description": "The unique identifier for the order.",
                }
            },
            "required": ["order_id"],
        },
    },
]
```

The other two tools go into the same list in the same shape.

**3. Pass the list with the request.** The Messages API receives the definitions through the `tools` parameter.

```python
messages = [{"role": "user", "content": "What is the status of order O2?"}]
response = client.messages.create(
    model=MODEL_NAME, max_tokens=4096, tools=tools, messages=messages
)
```

**4. Repeat `tools=tools` on later calls.** The recipe makes the same call, with the same `model`, `max_tokens` and `tools` arguments, when it sends tool results back to Claude. Only the `messages` list changes between the first request and the follow-ups.